An IT administrator, Daniel, looks after a small office with both Macs and Linux workstations. Two employees report that an add-on tool server they connected to Claude for Desktop misbehaves, and he needs to know where on each disk the app records what went on.

Those servers use the Model Context Protocol (MCP), and Claude for Desktop writes its MCP-related logging to files in a directory that depends on the operating system:

| Platform | Log directory |
|---|---|
| macOS | `~/Library/Logs/Claude` |
| Linux | `~/.config/Claude/logs/` |

On the Mac, Daniel opens `~/Library/Logs/Claude`; on the Linux machine he looks in `~/.config/Claude/logs/`. In both he will find `mcp.log`, covering connections in general, along with files named `mcp-server-SERVERNAME.log` that hold the stderr output of an individual server.